**Fixing `timed out after 5000 ms` in a Claude Code mod test**

An error like `timed out after 5000 ms` from `claude plugin test` means a test for a Claude Code mod ran longer than it was allowed to. Five seconds, or 5000 milliseconds, is the limit that the `claude-code/testing` kit applies when a test sets none. To change it for one test, pass an object as the second argument to `test()` with a new value in milliseconds, such as `10000` for ten seconds. The field that holds this value is `timeoutMs`, written as `{ timeoutMs: 10000 }`.